An IT administrator named Gustav set up several guard scripts for Claude Code. The one that refuses file deletion leaves a clear explanation behind. The one attached to `ConfigChange` leaves nothing, and he wonders whether it is broken.

Silence there is expected. His scripts are hooks, shell commands that Claude Code runs at specific lifecycle events. When a hook produces a blocking error, the transcript view, opened with `Ctrl+O`, shows on most events the message that came with the block, for example:

```text
Blocked: rm commands are not allowed
```

On a few events, such as `ConfigChange` and `Elicitation`, no message appears. A missing message on those events therefore doesn't show that the block failed. For execution details, Gustav can read the debug log, either by starting Claude Code with `claude --debug-file /tmp/claude.log` or by running `/debug` mid-session.